Before paying double for speed on Opus 5.5, look at the shape of the workload. A task built from many short Claude API calls has little output to accelerate in each call, and the premium option improves the rate of output generation (OTPS) much more than the wait for the first token (TTFT), so it might not pay off there. Where the work requires Opus 5.5's level of intelligence and shaving seconds is worth two times the standard price, the right choice is fast mode.